**Direct GitHub API calls from Claude Code's footer**

A token from `gh auth token`, `GH_TOKEN`, or `GITHUB_TOKEN` was used for a direct GitHub API call in Claude Code 2.1.251 (August 28, 2026), replacing the earlier use of `gh pr view`. The switch applied when telemetry is off and on three platforms, Foundry, Vertex, and Bedrock. The interface element that made these calls was the PR badge in the footer, where PR stands for pull request.